**How does a client know whether to send another request?**

After each response in a long turn, the client has one thing to check: did the Claude API offer a token to continue with? If so, the client appends the finished blocks to `messages`, sets `resumption.token` to the token it just received, and resends the request, leaving untouched every field that is not permitted to change. Then it checks again. The signal it watches is `stop_details.resumption` with the type `available`, which keeps the loop going in Resumable Messages, a beta feature.